An independent consultant is hired by a furniture retailer to learn why shoppers abandon purchases, a question that sales figures alone cannot answer. He looks for software built for people who do his kind of work from start to finish. Quillit, the Civicom product built on Claude, serves qualitative market researchers who seek to understand the "why's" in business and consumer behavior. Their workflow runs through five stages: pre-research, respondent recruitment, data collection, analysis and reporting. According to Anthropic's case study, Quillit aimed to streamline this entire process, covering all five stages, while maintaining high data privacy and security standards.